**Worked example: adding payment checks to the Claude Code Security Reviewer Action**

Suppose a repository contains payment code and its team wants the Claude Code Security Reviewer Action (`anthropics/claude-code-security-review`) to look for abuses of payment logic. The team starts from the documentation's business-logic example and saves it in `.github/custom-security-categories.txt`:

```
**Payment Processing:**
- Transaction replay vulnerabilities
- Currency conversion manipulation
- Refund process bypass
```

The text matches the format of the default categories: a descriptive bold header of the form `**Category Name:**`, then bullets that name specific vulnerabilities or patterns in clear, actionable terms.

Next, the workflow step points to the file:

```yaml
- uses: anthropics/claude-code-security-review@main
  with:
    custom-security-scan-instructions: .github/custom-security-categories.txt
```

When the action runs, the file's contents are placed in the security audit prompt after the default "Data Exposure" category. Nothing from the default scan is dropped, and Payment Processing is checked in addition to the built-in categories.

The team then reviews its file against the five best practices in the documentation:

1. **Be specific.** Each bullet should say clearly what constitutes the vulnerability.
2. **Include context.** The file should explain why the issue is a vulnerability in this environment.
3. **Provide examples.** Where possible, it should describe specific attack scenarios.
4. **Avoid duplicates.** The default categories should be checked for overlap.
5. **Keep it focused.** Only categories relevant to the codebase belong in the file.